**My pod crashed right after sending a refresh to `auth.claude.com`, before it read the reply. Do I get a second chance?**

Usually one, if you act fast. In Claude Platform OAuth Linked billing, a Beta Service for billing a customer's Claude usage with their own OAuth token, each refresh replaces the refresh token you sent. When that replaced token reaches `auth.claude.com` again for the first time within 30 seconds, you get a fresh access and refresh token, and the pair you never saw is revoked.

The exception is a token that was under 30 seconds old when it was replaced: that resend gets `invalid_grant`, though the connection stays. A resend after 30 seconds ends the connection, so a slow pod restart must not replay the token.